Reading the limits comes before filling in any form, because an ineligible organization may still have its submission accepted and then be unable to use what it requested. This matters for companies seeking Enterprise Frontier Safeguards (EFS), a beta program, on any of three platforms: Claude Models on Google Cloud (Anthropic managed), Claude Platform on AWS, or Claude Platform. All three apply in the same place, Anthropic's site for program applications, called the Verification Portal.